An outdated internal tool can be given a modern interface and current integrations by rebuilding it, and the organization does not have to go through a full development cycle to get there. That is the claim made under "Legacy system replacement" in the Claude Marketplace listing for Base44, an app-building platform that is powered by Claude.